**What goes between submitting a batch and reading it?**

*Right now my next line after `Create` starts reading results. A reviewer said a step is missing but didn't say which. Anthropic C# SDK, Message Batches.*

The missing step is polling, which means checking the batch repeatedly until it has finished processing. Loop while `ProcessingStatus` isn't `"ended"`, and on each pass sleep and then fetch the batch again:

```csharp
while (batch.ProcessingStatus != "ended")
{
    await Task.Delay(TimeSpan.FromSeconds(60));
    batch = await client.Messages.Batches.Retrieve(batch.ID);
}
```

Here the pause is 60 seconds. Assigning the `Retrieve` result back to `batch` gives the loop condition a fresh status to test. Start reading with `client.Messages.Batches.ResultsStreaming(batch.ID)` only after the loop exits.